A game studio sets up a separate Claude workspace for every new title by script and retires it when the project ends. The platform engineer has to write the script's IAM policy and wants to know how CloudTrail categorizes these calls.

Claude Platform on AWS gives each workspace route its own action in the `aws-external-anthropic` namespace:

| Route | IAM action |
| --- | --- |
| `POST /v1/organizations/workspaces` | `CreateWorkspace` |
| `GET /v1/organizations/workspaces` | `ListWorkspaces` |
| `GET /v1/organizations/workspaces/{id}` | `GetWorkspace` |
| `POST /v1/organizations/workspaces/{id}` | `UpdateWorkspace` |
| `POST /v1/organizations/workspaces/{id}/archive` | `ArchiveWorkspace` |

Setup needs `CreateWorkspace`, and retirement needs `ArchiveWorkspace`, which `UpdateWorkspace` does not replace. All five are CloudTrail Management events, since workspace actions are organization-scoped control-plane operations. Inference calls, by contrast, are Data events.